**Moving files between Claude and a connector's tools**

Some tools need a file that the user has, and others produce a file to hand back. An MCP (Model Context Protocol) server built for Claude can support both uploads and downloads without placing the bytes in the tool call or in the tool result. The capability is called file transfers. It has limits of its own, and a server becomes bound by them as soon as it advertises support.